`new_tab` results report the address at which the tab was opened. In the Claude API's browser use tool (`browser_toolset_20260801`), your executor puts that address in the `url` of the new tab's entry in the `browser_state` block, the structured tab report. A destination that the tab later redirects to does not belong there. A tab opened at `about:blank`, for instance, is reported with `"url": "about:blank"`. Results for later calls carry whichever URL the tab has at that time.